After a maintenance window, a backend developer named Tomás notices that his stock-lookup endpoint has turned sluggish, yet no errors are showing up. He wonders how something can be this slow without failing.

A fictional case from Anthropic's "Ship Your First Managed Agent" workshop matches the pattern. In the workshop's seed memory, the sample incident INC-2190 (dated 2026-03-03) has a Redis restart during maintenance emptying the SKU availability cache, the store of quick answers about product stock. Every lookup then fell through to the ledger aggregate on db-inventory, which takes 200 to 500ms uncached.

The write-up's lesson reads: "SKU availability is only fast because of the cache. Anything that bypasses it turns a 40ms endpoint into a 500ms one. No errors, just slow, so it is easy to miss." For Tomás, that means checking whether maintenance emptied or bypassed a cache his endpoint depends on.